**Does Claude run my function itself when it decides to use a tool?**

I defined a tool for the Claude API and assumed Claude would run it and answer. All I got back was a request for a tool call. Did I set something up wrong?

Your setup is fine. When you give Claude a tool backed by your own function, Claude only requests the call. Your code has to execute the function and then send the results back to Claude in a follow-up request. That return trip is what completes the tool use workflow, because it gives Claude the information it asked for. If a user asks for the current time, for instance, Claude requests your time function, your server runs it, and your server passes the output back so that Claude can answer.